**Q: Does Zoom actually check my S3 credentials against the bucket during BYOS setup? I believe it does, but I'd like to know how, and how I confirm it all works.**

It does. To validate credentials for Zoom Video SDK BYOS (Bring Your Own Storage), the feature that saves cloud recordings directly to Amazon S3, Zoom performs HTTP PUT, GET and LIST operations against your bucket.

A separate test follows that verification. The last setup step in the BYOS guide of the Zoom plugin for Claude is to record a Video SDK session and then check that the recordings appear in your S3 bucket.